**Q: I'm writing the token endpoint handler. When a self-hosted Claude Managed Agents deployment asks for an access token, is it some proprietary Anthropic exchange?**

No, it builds on OAuth standards. The deployment sends a workload authorization grant, the signed credential that it trades for an access token. The grant is a JSON Web Token (JWT), and it arrives under the JWT bearer grant type from RFC 7523. Two request parameters come with it: `resource`, which names the MCP server, and `scope`, which names the access requested. The JWT's `typ` follows the Workload Authorization Grant draft specification, and the header value to expect is `oauth-wag+jwt`. If `scope` is absent, treat your default as the request.